Several Claude Managed Agents parameters accept one of multiple shapes: a tool entry, a permission policy, a per-tool config, a session's agent reference, its async tools setting. Go code picks the shape by filling in one pointer field on a union struct, and such fields begin with `Of`. The matching names are `OfAgentToolset20260401`, `OfAuto` (from Go SDK 1.72.0), `OfWebFetch` or `OfWebSearch`, `OfBetaManagedAgentsAgent` (spelled `OfBetaManagedAgentsAgents` up to Go SDK 2.16.0) and `OfEnabled`.

```go
Agent: anthropic.BetaSessionNewParamsAgentUnion{
    OfBetaManagedAgentsAgent: &anthropic.BetaManagedAgentsAgentParams{
        ID:      agent.ID,
        Version: anthropic.Int(agent.Version),
    },
},
```